Anthropic's Python quick start for programmatic tool calling (tool calls made from code Claude runs in a container) sends claude-opus-5-6 a sales question about the West, East and Central regions, with `max_tokens=4096`. Its `query_database` tool requires a `sql` string and is described as returning a list of rows as JSON objects. Claude's code queries the database multiple times and aggregates the results.

```python
client = anthropic.Anthropic()

response = client.messages.create(
    model="claude-opus-5-6",
    max_tokens=4096,
    messages=[
        {
            "role": "user",
            "content": "Query sales data for the West, East, and Central regions, then tell me which region had the highest revenue",
        }
    ],
    tools=[
        {"type": "code_execution_20260120", "name": "code_execution"},
        {
            "name": "query_database",
            "description": "Execute a SQL query against the sales database. Returns a list of rows as JSON objects.",
            "input_schema": {
                "type": "object",
                "properties": {
                    "sql": {"type": "string", "description": "SQL query to execute"}
                },
                "required": ["sql"],
            },
            "allowed_callers": ["code_execution_20260120"],
        },
    ],
)
```